Samir administers the website of an amateur choir. Its members-only rehearsal recordings and committee minutes sit at unlisted addresses with no login, and a member has just seen the minutes turn up in a Claude answer that used web search. Deleting the files is not an option, because the singers still need them.

Password protection fits this case. Confidential or private content on a site needs to be password-protected so that only authorized users can access it, and doing so also prevents that content from appearing in Claude outputs that rely on web search. It works for all content types, so it covers both the recordings and the documents. Samir should expect a delay for the minutes: content that already appears is removed from Claude's search results eventually, not the moment the password is added.